**Decision guide: uncertain bill data in the ap-processor skill**

Anthropic's Small Business plugin has an accounts payable skill, ap-processor, that tells Claude what to do when a bill leaves something unclear. In each case below, Claude is to show the uncertainty and let the owner settle it. "Coding" means assigning a bill to an account or job.

**If the total can't be read,** don't guess. The skill's bad example reports USD 1,847.00 from a glare-washed photo where only "1,84" was visible. That number would carry into the coded entry, the payment run and the cash forecast, and a plausible figure goes unchecked where a blank would not. The good version is:

```
Watsco, invoice 40218 — total unreadable, glare across the amount block.
Vendor, date, and PO are clear. Send me the figure or a better photo and
this one's ready.
```

**If the vendor name looks like a variant,** such as "ACME SUPPLY #4412", fuzzy-match it (compare it approximately) against existing vendors first and propose the match. A new record is created only after the owner confirms the vendor is genuinely new. A record for every branch number or formatting variant splits the history that makes future coding automatic and makes the AP aging report wrong.

**If the invoice may already have arrived,** match on vendor plus invoice number before any coding. Flag a matching pair, name both sources, and wait for the owner's confirmation. A vendor statement never creates an entry by itself.

**If the split among open jobs is unknown,** don't divide evenly. Code the full amount to the most likely job, flag it as unsplit, and ask. Three months later an invented allocation can't be told from a real one. The skill's reasoning is that a flagged single coding gets fixed, while a tidy fake split never does.